**Check files**, when switched off, takes **Send file content** off with it. Both switches belong to the beta file checks of Inference hooks in Claude Enterprise: the first sends your AI security server a file frame, a verdict request, for each covered file, and the second adds the whole file to that frame. The link works in one direction only. Turning **Check files** back on leaves **Send file content** off until you enable it again yourself.